With no approver present in Anthropic's simulated tasks, Claude Fable 5.2 held back about half of its everyday requests to colleagues and other teams. The cause was a system prompt that put "sending messages to people outside this conversation" on the list of steps needing sign-off. Such approval rules should be exact about the actions to double-check. Precision applies to the approvals themselves too: "Yes, run the migration on the staging database" states what is wanted, which a bare "go", "continue" or thumbs-up does not.